**Creating, finding and editing workspaces with the Anthropic TypeScript SDK**

Two paths cover everyday workspace handling for an organization. On `/v1/organizations/workspaces`, POST adds a new workspace and GET fetches a `BetaWorkspacesPage` of existing ones. On `/v1/organizations/workspaces/{workspace_id}`, GET reads a single workspace and POST modifies it. Adding, reading and modifying each produce a `BetaWorkspace`. TypeScript code reaches these requests through the beta methods `create`, `list`, `retrieve` and `update` on `client.beta.organization.workspaces`.

```ts
// no workspace ID
client.beta.organization.workspaces.create({ ...params })
client.beta.organization.workspaces.list({ ...params })
// workspace ID first
client.beta.organization.workspaces.retrieve(workspaceID, { ...params })
client.beta.organization.workspaces.update(workspaceID, { ...params })
```